Get Skill Version on the Claude API can be called with curl against `api.anthropic.com`. The URL takes the skill's identifier from `$SKILL_ID` and the version from `$VERSION`. The request sets `anthropic-version: 2026-10-21` and authenticates by sending `$ANTHROPIC_API_KEY` as a bearer token in the `Authorization` header. The call returns a `SkillVersion` object.

```bash
curl https://api.anthropic.com/v1/skills/$SKILL_ID/versions/$VERSION \
    -H 'anthropic-version: 2026-10-21' \
    -H "Authorization: Bearer $ANTHROPIC_API_KEY"
```